# Troubleshooting: an exported variable doesn't reach commands in a Claude Desktop session

**Symptom.** On macOS or Linux, you set a variable with `export` in `~/.zshrc` or `~/.bashrc`. A command that Claude runs in the Code tab of Claude Desktop either lacks the variable or sees the wrong value.

**Version check.** Find out which Claude Code version the session runs. Versions before v2.1.304 don't pass exported variables to commands.

**Fixes, in this order:**

1. Start a new session and ask Claude to rerun the command.
2. Quit Desktop, reopen it, and start a new session.
3. When the value is present but wrong, look for a second definition in a saved environment (a reusable entry in the environment selector) or in the local environment editor (the form behind the gear icon on your computer's entry). Correct it there, then start a new session.
4. Put the variable in a saved local environment and start a new session from that environment. Variables such as `PATH`, `CLAUDE_CONFIG_DIR`, and `API_TIMEOUT_MS` follow their own instructions in place of this step.

**Special case: Desktop owns the variable.** `API_TIMEOUT_MS` and `ANTHROPIC_BASE_URL` are among the variables that Desktop sets itself, which explains why changing them does nothing in local sessions. Moving either one to a settings file doesn't help, since Claude Code ignores that value in a local session.

For `API_TIMEOUT_MS`, a local session gets `900000`, or 15 minutes. To wait longer, install the Claude Code CLI, set the variable in your shell, and run `claude` in your terminal:

```bash
export API_TIMEOUT_MS=1800000
claude
```